**Troubleshooting: an Anthropic SDK starter project won't load or start**

Before debugging a first Claude API program, compare its install, load and run steps with the standard ones for its language.

**PHP: the SDK classes aren't found.** Check that the script begins by loading Composer's autoloader with `require 'vendor/autoload.php';`. Then confirm that both packages were requested, the SDK and Guzzle 7:

```bash
composer require "anthropic-ai/sdk" "guzzlehttp/guzzle:^7"
php quickstart.php
```

**Ruby: `require "anthropic"` fails.** The SDK is the `anthropic` gem. Make sure that the project was initialized with Bundler, that the gem was added, and that the script is launched through `bundle exec`:

```bash
bundle init
bundle add anthropic
bundle exec ruby quickstart.rb
```

**Rust: `#[tokio::main]` doesn't compile.** The starter project has two dependencies. One is the `anthropic` crate, and the other is the Tokio async runtime with its `macros` and `rt-multi-thread` features enabled:

```bash
cargo add anthropic
cargo add tokio --features macros,rt-multi-thread
cargo run
```

**Java: the build tool doesn't launch the program.** The starter file is `QuickStart.java`, containing a top-level `static void main()`, and it belongs in the Java source directory, usually `src/main/java/`. Verify that the JDK is version 25 or later. Gradle users run `gradle run`, with `mainClass = "QuickStart"` set in the `application` block of `build.gradle.kts`. Maven users name the main class on the command line:

```bash
mvn compile exec:java -Dexec.mainClass=QuickStart
```

**Any language: a different credential is used than expected.** After `ant auth login`, the SDK uses the CLI sign-in automatically unless `ANTHROPIC_API_KEY` is set, so check for that variable in the current shell.